A form-builder product lets each customer design their own intake form. The developer wants Claude to fill in those forms from pasted text, but the fields change per customer and are only known when the request arrives, so he cannot write a class for each one ahead of time.

On Claude Platform, structured outputs make Claude's response follow a JSON schema sent with the request, and that schema can be plain JSON. A raw schema is the right route when the shape comes from a file, an OpenAPI spec, or code that assembles it at runtime, and not from a type in the programming language. His code builds the schema from the form definition, sets `additionalProperties` to `false` on every object, and passes it in `output_config.format` with `type` set to `"json_schema"` and the schema under `schema`.